**Chat Sessions tag, Zoom Team Chat API**

Chat Sessions is a tag (operation group) with two operations in the Zoom Team Chat API, both under a `/chat/users/{userId}/` path. The PATCH operation stars or unstars a channel or contact user. The GET operation lists a user's chat sessions. The `team-chat.md` reference of the Zoom plugin in anthropics/knowledge-work-plugins gives their paths and operation IDs:

```
PATCH /chat/users/{userId}/events    starUnstarChannelContact
GET   /chat/users/{userId}/sessions  getChatSessions
```